**Q: After flashing UIFlow 2.0, my board sits at the pairing screen and keeps printing heap and asyncio debug output. I'm guessing that's harmless rather than a freeze?**

Your guess is correct. According to the m5-onboard skill in Anthropic's cwc-makers plugin, which provisions M5Stack ESP32 devices, the UIFlow 2.0 firmware prints asyncio diagnostics while it waits at the pairing screen. The skill calls this the idle heap-debug loop and lists it among its critical gotchas as normal behavior. It specifically says not to interpret the repeating output as a hang.